**Q: I'm new to administering Claude for Government. The sign-in screen on our managed Claude Desktop machine looks right. What else should I test before calling it done?**

Run an end-to-end check with a test user who has been assigned a seat tier. Sign in to Claude Desktop as that user and send a message. Three things should happen:

1. Claude replies to the message.
2. The model picker lists the models available to that user.
3. Any banner you set on the Config page of the Claude for Government web portal appears in the app.

The banner check applies only if you have set one. A short Claude Desktop banner is a handy way to confirm that your agency's settings reach the app.